A tool implementation running under the tool runner of the Anthropic C# SDK sometimes needs the model to receive content flagged `is_error: true`. It arranges this by throwing a signal that tells the runner to return such content. Since that signal doesn't count as a failure, CLAUDE.md in anthropics/anthropic-sdk-csharp lists it among the types kept outside the `AnthropicException` family. The type to throw is `BetaToolError`.